Niko installed an add-on that intercepts Claude's tool calls. Afterward, the mode in which Claude does its work through scripts wouldn't start, so he uninstalls the add-on each time he needs that mode.

The mode is Code Mode in Claude Code, and the add-on is a mod that hooks tool calls. Claude Code 2.1.327 (November 17, 2026) changed Code Mode to no longer refuse to start when an installed mod hooks tool calls. Niko can check his version with `claude --version`, update to 2.1.327 or later if needed, and leave the mod installed.

Administrators kept their control: an administrator can still keep Code Mode off in managed settings. If Niko is on a company-managed setup and Code Mode stays unavailable after updating, he should ask his administrator whether managed settings turn it off.